**Why MCP webhook failures are reported only as categories**

If a server echoed an endpoint's actual reply back to the subscriber, an attacker could register a URL of their choosing and read its responses. The MCP Events extension (SEP-3415, Final, created 2026-10-05) blocks that by forbidding raw bodies, headers and status lines in the failure report. The server instead generates one of six strings: `connection_refused`, `timeout`, `tls_error`, `http_4xx`, `http_5xx`, `challenge_failed`. These values show up in two places: as `data.reason` when `events/subscribe` synchronously returns a `CallbackEndpointError`, and as `lastError` in the optional `deliveryStatus` object of a refresh response.